# Reading the code: two snippets that store a new MCP tunnel connect token

Replacing a leaked connect token on a Claude Enterprise MCP tunnel means storing the new value where the install reads it. The Bash snippets for Helm and Docker Compose share one pattern: `read -rs TOKEN` takes the token silently, `[ -n "$TOKEN" ]` stops on empty input, and `printf %s "$TOKEN"` pipes the value to a command that reads `/dev/stdin`.

## Helm, when you store the token yourself

```bash
(
  printf 'Connect token: '; read -rs TOKEN; echo
  [ -n "$TOKEN" ] && printf %s "$TOKEN" |
    kubectl -n mcp-tunnel create secret generic "tunnel-connect-$(date +%Y%m%d%H%M)" \
      --from-file=connect-token=/dev/stdin
)
```

The destination is a new Kubernetes Secret with a timestamp in its name and the token under the key `connect-token`. `kubectl` prints that name, which then goes into `tunnel.connectTokenSecret`. An install with another name uses it in place of `mcp-tunnel`.

## Docker Compose

Run this in the install's deployment directory:

```bash
(
  sudo -v && printf 'Connect token: ' && read -rs TOKEN; echo
  [ -n "$TOKEN" ] && printf %s "$TOKEN" |
    sudo install -m 0400 -o 65532 -g 65532 /dev/stdin data/connect-token &&
    sudo ls -l data/connect-token
)
```

Here the destination is the file `data/connect-token`, written with mode `0400` and with owner and group `65532`. The closing listing is the check: it should show the current time and a size above zero.

Storing the file is followed by recreating the tunnel client with `docker compose up -d --force-recreate --no-deps tunnel-client`. Success appears in `docker compose logs tunnel-client` as `relay authenticated` with no `at capacity` line. Any other result means looking up the cause among the tunnel client errors.